**Q: Is `while response.stop_reason == "pause_turn"` fine for resuming Claude API turns, or am I asking for trouble?**

**A:** An unbounded loop like that risks running forever, so cap it. `pause_turn` signals that the server-side loop for tools such as web search or code execution reached its iteration limit, and a resumed request can come back paused again.

One Python pattern uses `for _ in range(5):` to allow 5 resumes and then gives up:

```python
if response.stop_reason == "pause_turn":
    raise RuntimeError("giving up: turn still paused after 5 resumes")
```

The cap matters everywhere you resume. If your main agent loop already handles `pause_turn` by appending the response and sending the request again, it needs no separate resume block, but its resumes should still be limited.